**Our scan record says "The scan couldn’t open every file." and the skill is marked Caution. What triggered that?**

The skill contains a kind of file that the scan can't open and that always draws this result. In Claude Desktop on third-party (3P) with skill scanning on, if the rest of a skill or plugin passes but it includes programs, compiled libraries, archives, or Office files that can hold macros, such as `.docm`, the result is **Caution**. The summary in the scan record, the log record sent to your OpenTelemetry collector, then begins with that sentence. The scanning model saw at most the names of those files. Skills with such files can be saved in Claude Desktop 20.3155.0 or later, and uploaded plugins from 20.10192.0.